**Where `workflow_run.*` events are delivered**

Run events, the `workflow_run.*` events of Claude Managed Agents (beta), report on a workflow run, which is the execution of a program that an agent wrote to run many agents. They arrive on the session's event stream, which is the stream of the primary thread. Listing the session's events returns them as well. Run events do not trigger webhooks.